An operations associate browsing an advisor's analytics library sees dated entries for the same household piling up, and she asks whether they are duplicates made by mistake. They are deliberate. The portfolio-rebalance-review skill in the Claude for Financial Advisors plugin builds each new saved portfolio as a saved household with this name:

`"{Household Name} — Rebalance Review {YYYY-MM-DD}"`

The entries are dated and accumulate because, as the skill explains, the analytics platform is not a system of record and its portfolios are point-in-time artifacts. Each review keeps the data its own figures were computed against. A name is never reused. Names must be unique among the advisor's saved portfolios and households, compared trimmed and case-sensitively, so a second run on the same day takes a short distinguishing suffix.